**A feature flag scheduled a week too early**

The backend team of a pub-trivia game taught its in-house log checker a second signature type and set a flag to reject anything lacking it, starting the first day the new key signs. That date needs to move.

In the Access Transparency transparency log (beta, Compliance API), the ML-DSA-65 key begins signing checkpoints, the log's signed statements, on February 5, 2027, next to the ECDSA key. A custom verifier that supports ML-DSA-65 should require that signature in addition to the ECDSA one. Before February 12, 2027, however, it should accept a checkpoint that arrives without it.

The flag therefore belongs on February 12, one week after signing starts. This applies only to verifiers that support the algorithm; one that does not must skip keys whose `algorithm` it cannot handle.